**`allowManagedPermissionRulesOnly` and plugins**

For plugins, the Claude Code managed setting `allowManagedPermissionRulesOnly` means that the `allowed-tools` field in a plugin's skills and commands is ignored. Certain exempt sources are the exception, and the field isn't ignored for those. The setting doesn't decide whether a plugin loads: a plugin whose `allowed-tools` field is ignored is not stopped from loading.